Noncurrent versions are the second stage of expiry in a Claude Enterprise Frontier Safeguards (EFS) Amazon S3 bucket. A transcript becomes noncurrent after `transcripts_expiry_days` (1 to 28, default 28, to be changed only when Anthropic gives you another number), and that version expires 3 days later. Review cases, notices and your responses expire `review_expiry_days` after being written or replaced, then remain noncurrent for the same number of days again. Review summaries follow whichever variable is shorter and stay noncurrent for 3 days at most. Deleting all versions of a review file removes it at once.